A print shop's web developer wrote out the shop's file-preparation rules, covering bleeds, color modes and fonts, and counter staff copy them into claude.ai chats from a shared note. They often forget, or grab an old version.

On claude.ai the rules can be added as a custom Agent Skill, a folder of instructions that Claude applies when a request matches. The developer builds the folder, compresses it and uploads it as a zip file:

```
prepress-rules/
  SKILL.md
  color-guide.md
```

`SKILL.md` needs YAML frontmatter with a `name` and a `description` of what the Skill does and when to use it. Two conditions apply to the upload: the account must be on a Pro, Max, Ultra, Team or Enterprise plan, and code execution must be enabled. The zip upload is the claude.ai route. For the Claude API, custom Skills go through `/v1/skills`.